**Q: When initializing the Zoom Video SDK on Linux, heap memory mode only needs setting for video, since audio and screen share are separate concerns. Correct?**

A: Not according to the quick start in the video-sdk/linux skill of the partner-built Zoom plugin for Claude (anthropics/knowledge-work-plugins). It sets all three raw data memory modes on `ZoomVideoSDKInitParams`, for video, share and audio, to `ZoomVideoSDKRawDataMemoryModeHeap`, and the skill says to always use heap mode for raw data. The same block sets `domain` to `"https://zoom.us"`, turns on `enableLog` and supplies a `logFilePrefix`.

```cpp
ZoomVideoSDKInitParams init_params;
init_params.domain = "https://zoom.us";
init_params.enableLog = true;
init_params.logFilePrefix = "bot";
init_params.videoRawDataMemoryMode = ZoomVideoSDKRawDataMemoryModeHeap;
init_params.shareRawDataMemoryMode = ZoomVideoSDKRawDataMemoryModeHeap;
init_params.audioRawDataMemoryMode = ZoomVideoSDKRawDataMemoryModeHeap;
```